Suppose an application has older Claude Managed Agents sessions that use async tools, and its attempts to create more begin failing with `is not available for this session` (400, `async_tools_unsupported`). One possible cause is that Anthropic has stopped offering the feature for new sessions. The older sessions don't lose anything in that case, because in the Managed Agents beta a session that already exists retains its async tools.